UnpauseDeployment resumes a paused scheduled deployment in Claude Managed Agents (beta). A scheduled deployment runs an agent on a recurring cron schedule, and unpausing picks that schedule up from its next occurrence.

```
POST /v1/deployments/{deployment_id}/unpause
```

There is no backfill, so firings that were missed during the pause are not run afterward. The Python and TypeScript SDK method is `client.beta.deployments.unpause`.